An old cron job at a real-time auction-alerts company calls `GET /v1/organizations/usage_report/messages` and `GET /v1/organizations/cost_report`. The company is choosing between Claude Platform on AWS and Claude Models on Google Cloud (Anthropic managed) and wants reporting that works on either.

The job's two endpoints are the Admin API's legacy reports, and their availability differs:

| Endpoint | AWS | Google Cloud |
| --- | --- | --- |
| Legacy usage report | No | Yes |
| Legacy cost report | No | No |
| Usage and cost analytics (beta) | Yes | Yes |

The portable choice is `GET /v1/organizations/analytics/usage` with `GET /v1/organizations/analytics/cost`. With curl, each request needs `anthropic-beta: analytics-usage-cost-2026-08-24`. Their `starting_at` must be on or after 2026-01-01 and within the last 456 days, and data typically lands within 4 hours but can take up to 24. Admin API keys work on neither platform, so calls use AWS or Google Cloud credentials.